**Design note: joining an MCP server's spans to a Claude API trace**

*Goal.* Our MCP (Model Context Protocol) server records its own OpenTelemetry spans. We want them nested under the spans that the Claude API emits, so a tool call reads as one trace.

*Mechanism.* The Claude API places a W3C `traceparent` value in `params._meta` on requests such as `tools/call`. For `tools/call`, that value references the API's MCP client span. Our server reads the value and uses it as the parent context for its own spans.

*Where it applies.* Both the Messages API's MCP connector and the Managed Agents MCP connector pass this context. Either of two conditions makes the API send it: the original request carries a `traceparent` header, or a destination receives that request's spans. A destination is the OTLP endpoint configured to receive API spans.

*Unsampled requests.* A `traceparent` includes a sampled flag. When the caller's header has the flag off, the Claude API produces no span of its own for the request. It still forwards the `traceparent` to our server, with the flag unchanged. Receiving the value is therefore not a signal to record. Our server should read the flag and use it to decide whether to keep its own spans.

*Decision.* The server extracts `traceparent` from `params._meta`, parents its spans on it, and skips recording when the sampled flag is off.